Customers tap the help button in Sofia's Android delivery app and nothing appears on screen. She is the only developer on call and needs a short list of suspects. The Zoom plugin in Anthropic's knowledge-work-plugins repository has a Contact Center Android runbook whose fast decision tree covers this symptom. When the Zoom Contact Center UI does not open, the tree points to an invalid `entryId` or `apiKey`, or to a missing init/listener sequence.

Sofia starts with the credentials: `entryId` serves chat, video and ZVA entry points, while `apiKey` serves scheduled callback and campaign/tag use cases. If the value is valid, she turns to the sequence. The runbook expects the SDK context to be initialized early and listeners to be registered before actions such as starting the channel UI.